**Go SDK: how do I tell which goal a grader event belongs to?**

One session of mine runs several goals over its lifetime, and the evaluation events all look alike in my logs.

**Answer:** Match on the outcome ID. In Claude Managed Agents (beta), you start an outcome, meaning a target result graded against a rubric, by sending a `user.define_outcome` event. The session echoes that event back on receipt, now carrying `outcome_id` and a `processed_at` timestamp. Go and C# expose the ID as `OutcomeID`, Java as `outcomeId`, and PHP as `outcomeID`.

Record that value when the echo arrives. The `span.outcome_evaluation_start`, `span.outcome_evaluation_ongoing` and `span.outcome_evaluation_end` events that follow each include an `outcome_id` field too, with values like `outc_01a...`, so you can group your log lines by it.